Clinical Insights, the Claude-powered summary feature in Elation Health's electronic health record (EHR), helps "cut through the overload of EHR data," clinicians reported. They described it quickly summarizing focused condition management, recent visits, abnormal results and even suspected but undocumented conditions. Many of them use custom prompts to pull clinical events, messages, new results, incomplete care plan items, open care gaps and outside records together into a single, explainable view.